Priya manages the office of a dental practice that uses GoHighLevel. She is considering adding a billing plugin to Claude, and she suspects the team will later want other plugins from the same maker. Before she commits, she needs to know whether each one comes with its own subscription.

The listing for Invoices & Payments for GoHighLevel, a MakeBox plugin in the Claude plugin marketplace, answers this directly: "One MakeBox plan covers all the tools and all MakeBox plugins for GoHighLevel." By the listing's account, a single MakeBox plan covers every MakeBox tool for GoHighLevel, more than 700 actions in all, and every MakeBox plugin for GoHighLevel. If Priya starts with Invoices & Payments for GoHighLevel and later adds another MakeBox plugin for GoHighLevel, the same plan is the one that applies.